On a shared research server, an administrator tightened permissions on a group folder while a data analyst had a shell open inside it. The folder was still there, but when the analyst ran `claude`, it refused to start.

Claude Code distinguishes a deleted working directory from one it can't read for another reason. For a cause other than deletion, such as a permissions change, the message names the error code:

```text
Can't read the current directory (EACCES). Start Claude Code from a different directory.
```

The code in parentheses, `EACCES` in this case, told the analyst that the folder had not been deleted or moved, since that case produces the message "The current directory no longer exists". She followed the instruction in the message and started Claude Code from a different directory.